"Aren't these AI agents really for programmers?" asks Ingrid, an office administrator at a dental practice who has never written code. Anthropic addressed that impression in its July 7, 2026 announcement about Claude Cowork, the product where a user hands Claude a task and Claude works across connected tools until it is finished. Anthropic acknowledged that AI agents made their name writing code. When the company looked at how people use Claude Cowork, however, it reported that more than 90% of the usage was not software development, and that most of it was everyday knowledge work. Anthropic described it as work that is "rarely in anyone’s job description, but a large share of everyone’s week." By Anthropic's count, Ingrid's non-coding use would sit with the large majority.